**I'm new to embeddings. If I give Voyage AI a few strings in Python, what do I call and what comes back?**

An embedding is a numerical representation of text that lets you measure semantic similarity. With the `voyageai` Python package, you pass a list of strings to `embed()`, along with a model name and an input type:

```python
import voyageai

vo = voyageai.Client()  # reads VOYAGE_API_KEY
texts = ["Sample text 1", "Sample text 2"]

result = vo.embed(texts, model="voyage-4", input_type="document")
print(result.embeddings[0])
print(result.embeddings[1])
```

The vectors live in `result.embeddings`, a list holding one vector for each input string, so two in this case. With `voyage-4` at its default dimension, every vector has 1024 floating-point numbers. A model API key from MongoDB Atlas needs package version 0.3.7 or later.